A nightly data job at Hannah's research lab started failing, and she suspects that someone changed the level of access of the automated account that runs it. She wants to see the old level and the new one side by side before asking a colleague to restore it.

The Claude Compliance API shows this. In the feed at `GET /v1/compliance/activities`, the activity `platform_service_account_workspace_member_updated` records that a service account's workspace membership role was updated.

```
GET /v1/compliance/activities?activity_types[]=platform_service_account_workspace_member_updated
```

Hannah finds her account by `service_account_id` and `workspace_id`, then reads the `updates` array. Each object in it has a `type` naming the membership field that changed, either `"workspace_role"` or `"unspecified"`, along with the strings `previous_value` and `current_value`. In a `"workspace_role"` entry, `previous_value` is the role to restore. The `updates` array is optional, so a record may arrive without it.